A user of the Claude Code desktop app may find that the built-in browser is unavailable in Cowork and chat, both for their own use and for Claude's. That is the expected result when their organization has deployed the managed setting `disableBrowserExternalNavigation` with the JSON Boolean `true`. The same key blocks external browsing in the Browser pane, although localhost dev server previews in the Code tab still run.